**My agent has to search and read a lot before it can answer. Can I still force the final answer into a fixed format?**

Yes. The Claude Agent SDK has a feature for this called structured outputs. You describe the exact shape of the data you want back, and the agent stays free to use whatever tools the task calls for, over as many turns as it needs. At the end you receive JSON that has been validated against your schema. A recipe agent, for instance, can search the web first and then hand back an object with a name, ingredients and steps. One exception to plan for: when the output can't be validated within the SDK's retry limit, you get an error result in place of the structured data.